A warehouse inventory tool written in Go has started a session with its stock assistant and stored the session ID. The developer is now searching for the method that passes input into that running session.

In Claude Managed Agents (beta), a session is started from an existing agent and an environment, and input reaches it as events. The Go SDK method is `client.Beta.Sessions.Events.Send`. It takes the context, the session ID and a `BetaSessionEventSendParams` value whose `Events` field is a slice, `[]anthropic.BetaManagedAgentsEventParamsUnion`:

```go
_, err = client.Beta.Sessions.Events.Send(ctx, session.ID, anthropic.BetaSessionEventSendParams{
    Events: []anthropic.BetaManagedAgentsEventParamsUnion{{
        OfUserMessage: &anthropic.BetaManagedAgentsUserMessageEventParams{
            Content: []anthropic.BetaManagedAgentsUserMessageEventParamsContentUnion{{
                OfText: &anthropic.BetaManagedAgentsTextBlockParam{Text: "Summarize the stock report"},
            }},
        },
    }},
})
if err != nil {
    panic(err)
}
```

Even a single event goes inside the slice. The union field that is set picks the kind of event: `OfUserMessage` for a user message, or `OfUserToolConfirmation` for answering a paused tool call.